**Planning a workflow run alongside live Messages API traffic**

Imagine a product whose chat feature calls `claude-sonnet-5` through the Messages API all day. The same organization wants Claude Managed Agents to process a backlog with a workflow run, meaning one execution of an agent-written program that runs many agents. Dynamic workflows are in beta (header `managed-agents-2026-04-01`).

**The model limit is shared.** A run gets no allowance of its own. Each thread's model requests count toward the Messages API rate limits for the model that thread uses, together with other traffic. Threads on `claude-sonnet-5` therefore compete with the chat feature. Leave room for the run, or request higher limits.

**Estimate the load from the run limits.** Up to 64 threads work at once in a run, though the API doesn't guarantee that number. A session can hold 10 open runs by default. Each run can start 1,000 agents over its life and lasts up to 24 hours unless the agent sets another lifetime.

**Monitoring has a limit too.** Requests that retrieve or list the session, its threads and their events use the read limit for Managed Agents endpoints. Following the session's event stream avoids polling.

**Know the signals.** A thread's own stream can show a `session.error` of type `model_rate_limited_error` or `model_overloaded_error`. With `retry_status.type` set to `retrying`, the server is trying again and the thread is still working. With `exhausted`, the thread has failed.

**One more ceiling.** The server limits how much all of the organization's sessions do each minute. A thread that meets this ceiling stops, and its stream gets a `session.error` whose message names a rate limit. Wait a minute, then ask the agent to continue. With async tools, the server retries the affected tool call instead.